# Decision guide: which field of a project tag key answers your question?

The Claude Admin API describes each project tag key as a `BetaProjectTagKey` object, returned in the `data` array of `GET /v1/organizations/apps/project_tag_keys`. This part of the Admin API is in beta for eligible Claude Enterprise organizations. The guide below maps common questions to fields.

**What is this key called in a project's `tags`?** Read `key`. The `id` field is the object's identifier and begins with `tkey_`, while `type` is `project_tag_key` on every object and so does not distinguish one key from another.

**Is the key active?** Read `archived_at`. It is `null` for an active key; for an archived key it holds the RFC 3339 datetime of archiving. The companion field `created_at` gives the RFC 3339 datetime of creation.

**Can a project be given a particular value?** Read `allow_any_value`, a boolean about values outside the key's list. A key's listed values can be active or archived, which yields these outcomes:

| Value | `allow_any_value: true` | `allow_any_value: false` |
|---|---|---|
| Active listed value | Allowed | Allowed |
| Valid value not on the list | Allowed | Not allowed |
| Archived listed value | Not allowed | Not allowed |

The last row is the exception to remember: even with `true`, an archived listed value cannot be given to a project.

**Does the key apply beyond projects?** Read `allow_on_chats_and_sessions`, which says whether the tag key is also allowed on chats and sessions. An archived key always reports `false` here, so check `archived_at` when you want to know whether a `false` belongs to an active key.